Before approving a change of accounting software, a chief financial officer asks her team for numbers showing how much time other companies saved with an AI-based product. Anthropic's case study of Campfire, an accounting software provider whose platform is powered by Claude, reports three figures for Campfire's customers.

The first concerns the monthly close, the work of finalizing a month's books: customers reduced close times by three days per month on average. The second concerns bank reconciliation, which in Campfire's platform means parsing bank statements and identifying discrepancies: time spent on it fell by 90%. The third concerns reporting, where time spent fell by 50%. When the CFO passes these along, the wording matters. The three-day figure is an average across customers, and all three figures are results reported in the Campfire case study.